One platform on Amazon Bedrock can serve Claude to a mix of end customers, some enrolled in Enterprise Frontier Safeguards (EFS) and some not. Retained data from the two groups is handled differently. For the enrolled group, retained prompts and responses sit in storage that the customer controls, and flagged transcripts come back as Safety Cases for the bucket holder to investigate. For the group without EFS, any requests that are retained go to Amazon, which stores them and reviews them.